Priyanka teaches a coding course for adults changing careers. Her starter project, frozen in mid-July 2023, calls Claude with version 0.5.5 of the Anthropic TypeScript SDK. She keeps a hand-written list of model name constants in the project so that students have named values to choose from when they say which model to use.

The SDK gained its own help for this parameter shortly afterwards. Version 0.5.7 of anthropic-sdk-typescript, released on 2023-07-19, added a flexible enum to the model param, the request parameter that selects the model. An enum is a type that lists named values. Updating the starter project to 0.5.7 or later brings it in. If she moves the course to the messages endpoint, the matching change came later: version 0.17.0, released on 2024-03-06, added an enum to the model param for message.